**Prompt caching: hash order and exact matching**

Prompt caching on the Claude Messages API hashes the prefix of a request, meaning its leading content, in a fixed order: `tools` first, `system` second, `messages` last. A cache hit happens only when that prefix is identical, byte for byte, to the prefix of a recent request up to the cache breakpoint. Because of the ordering, the top-level `system` field sits near the very start of what is hashed, ahead of every message in the conversation.